More detail might be needed when terse instructions move from Claude Opus to Claude Haiku, even if they worked perfectly on Claude Opus. This is a possibility to check, not a certainty. For a developer who intends a single set of instructions to serve several models, the target is wording that all of those models handle well. That is the authoring goal for an Agent Skill, a package of instructions in a `SKILL.md` file, whenever it will be shared across models.